**Q: I'm looking at the Zoom plugin in Anthropic's knowledge-work-plugins repo. Where does it list which OAuth scope goes with which Zoom Meeting endpoint, and how do I read the scope names?**

Open `skills/oauth/references/granular-scopes.md` inside the partner-built Zoom plugin in anthropics/knowledge-work-plugins. That file is the granular OAuth scopes reference, and its tables pair each Zoom Meeting API endpoint with the granular scopes listed for it. The names follow the pattern `product:action:resource`, and variants add `:admin` or `:master` at the end. Reading a meeting summary shows all three forms:

```
meeting:read:summary
meeting:read:summary:admin
meeting:read:summary:master
```

Here `meeting` is the product, `read` is the action and `summary` is the resource.